# Worked example: three Claude Console roles on one project

Priya, Tomás, and Wen share an organization in the Claude Console. Priya is a Limited Developer, Tomás is a Developer, and Wen is an Admin. Following one project shows who can handle each task.

**Setting up the integration.** Priya takes care of the API key and a webhook endpoint, since a Limited Developer can manage both. She also manages the vault and credentials that the project relies on, tries prompts in the playground, and writes code with Claude Code. All of this falls within her role.

**Adding an MCP tunnel.** The project needs a new MCP (Model Context Protocol) tunnel. Priya and Tomás can both view tunnels, as can holders of the User, Claude Code User, and Billing roles. Creating a tunnel is an Admin permission, so Wen does it.

**Investigating a session.** One session gives an unexpected result. Tomás views its session trace and downloads a file, both of which the Developer role permits. His role also covers the playground, Claude Code, API keys, webhook endpoints, vaults, and credentials, so he could have done Priya's setup work himself.

**Sending an event.** The team decides to send an event to a session. That ability is listed for the Admin role and covers active sessions, which are those that have not been archived. Wen checks that the session is still active and sends the event.

**Checking spending.** At the end of the week, either Priya or Tomás can look at the numbers, because Limited Developer and Developer both include viewing usage and cost data.